**How many calls per minute does Claude's Message Batches API accept? I assumed the per-model RPM from the Messages API carried over.**

It doesn't carry over. The Message Batches API has its own set of rate limits, shared across all models rather than assigned model by model. One of them is a requests per minute (RPM) limit to all API endpoints, and it depends on your organization's usage tier:

| Tier | Maximum RPM |
| --- | --- |
| Start | 1,000 |
| Build | 2,000 |
| Scale | 4,000 |

These are the standard limits for each tier, and they are maximum allowed usage rather than guaranteed minimums. New organizations may start in the Evaluation tier with lower limits while account history is established.